Padding is a failure mode in reporting Claude API latency options: the list is filled out with items that don't matter. The remedy is to limit the report to the handful of things that bear on the decision the reader has to make. Trimming has a limit of its own, since the report still has to say what is untested. Dropping that disclosure to keep things short leads into the companion mistake, hiding what wasn't tried.